**Prototyping an MCP extension without waiting for a SEP**

A prototype of a Model Context Protocol (MCP) extension can begin before any SEP has been drafted, or afterward. When an `ext-<area>` repository already exists, an Extension Maintainer can place the work in `specification/experimental/`, needing only approval from an Extension Maintainer who is not the pull request's author. The other route is open to any Maintainer: a new `experimental-ext-<name>` repository, which has no need for stage directories because all of its content shares one stage. SEP-3392 (created 2026-09-25) names that stage Experimental.